**New Remote Control sessions fail with no program to run**

If the file a Claude Code `claude remote-control` server started from has disappeared and no newer version is available, the server can't start new sessions for your phone or browser. Versions before v2.1.318 had this failure even with a newer version present. Recovery takes three steps: stop the server, reinstall Claude Code in case `claude` no longer runs in the shell, then launch `claude remote-control` again. You can recognize the problem by errors such as `Session failed: spawn error:` with `ENOENT` or `Session failed: program not found:`.